# Design note: driving a remote desktop through `execute`

**Goal.** Claude should operate a desktop through the beta computer toolset (`computer_toolset_20260801`) of the Anthropic Python SDK, with the desktop kept apart from the application.

**Layout.** Each session gets one container or VM of its own. It holds no credentials, has no host mounts, and can reach only the hosts that the task needs. The model loop, the toolset object and the API key all live outside it.

**Hook.** A driver subclasses `BetaAbstractComputerToolset20260801` and can override `execute(context, name, input)` in two ways. Calling `super().execute(...)` inside the override wraps code around every call. Leaving `super()` out lets the driver forward every call to a remote desktop, which is the choice here.

```py
class RemoteDesktop(BetaAbstractComputerToolset20260801):
    def __init__(self, backend, **options):
        super().__init__(**options)
        self.backend = backend

    def execute(self, context, name, input):
        return self.backend.forward(name, input)  # our own transport

desktop = RemoteDesktop(
    backend,
    confirm=confirm,
    configs={"zoom": {"enabled": False}},
    tool_configs={"cache_control": {"type": "ephemeral"}},
)
```

**Consequences.**

- An `execute` override marks every tool as served, so the model is offered the whole family. Our remote side has no `zoom`, so the `configs` option, which turns single tools off, disables it. Any other unserved tool needs its own entry there.
- `execute` runs after `confirm`, the callback that approves each call. An input altered inside `execute` is checked by nothing, so the override forwards `input` unchanged.
- `tool_configs` sets `cache_control` to `{"type": "ephemeral"}` on the toolset's `tools[]` entry.